**Splitting moderation between automatic filtering and human review**

An application often wants some comments removed with no person involved and others placed in front of a reviewer. A binary violation flag offers only two outcomes, which leaves little room to tune how aggressive moderation is. With the Claude API, the flexible alternative is to have Claude assess how risky each comment is and let the surrounding system route it by that result, either to an automated filter or to a human review queue. This technique is risk-level assignment, returned in Anthropic's example as a numeric `risk_level` field from 0 to 3.